A QA tester named Priya finds bugs on her commute and types them into a notes app, then copies them into Linear once she reaches her desk. A Claude connector, which lets Claude act inside a connected service, removes the copying.

After she connects Linear on Claude or Claude Desktop, it becomes available the next time she logs in on Claude for iOS or Android. To use it in a conversation, she clicks the "+" button in the lower left of the chat (or types "/"), hovers over "Connectors," and toggles Linear on for that conversation. Claude then uses the service when it's relevant to her requests. Asking "Create a new issue for the login bug" leads Claude to create the issue in her Linear workspace.